An approved-channels setup for Claude Tag, the feature that puts Claude in Slack, has two parts: turn Claude on in each approved channel, and turn it off by default. Both parts are needed because any member can invite Claude to a public Slack channel. The per-channel part can be done with the Claude Tag API, which is in beta and available to Claude Enterprise organizations only.